Noor's first attempt at test data for a résumé-screening prompt was a one-line request for "some sample values". She wants to write a more careful request and isn't sure what it should contain.

The Claude Cookbook notebook "Generate synthetic test data for your prompt template" (August 16, 2024) offers a pattern in its two data-generation prompts, one for users who supply example values and one for users who don't. Both start by giving Claude context about the situation. Both then direct Claude to think carefully through the specs of each variable (a double-curly-brace placeholder) individually, and through the user's prompt template as a whole, before outputting test cases.

In the version with examples, that thinking goes in `<planning>` tags and covers the template's goal, who supplies each value in production, and length, format and tone. The Python notebook uses the Claude API with `claude-sonnet-5-5`.